**I heard newer Claude models reason automatically. Why does Opus 4.7 never return a `thinking` block for me?**

Claude Opus 4.7 (`claude-opus-4-7`) has thinking off by default, and so does Claude Opus 4.8 (`claude-opus-4-8`). Both think only when the Messages API request sets `thinking`. Their one supported mode is adaptive thinking, in which Claude determines when and how much to think:

```python
import anthropic

response = anthropic.Anthropic().messages.create(
    model="claude-opus-4-7",
    max_tokens=16000,
    thinking={"type": "adaptive"},
    messages=[{"role": "user", "content": "Plan a no-downtime move of a 2 TB orders table."}],
)
```

This Python SDK call turns thinking on, although Claude can still skip it for a request that doesn't need it. Manual extended thinking (`type: enabled` with `budget_tokens`) is not an option on either model and returns a 400 error.